The final course quiz of AI Fluency for Small Businesses, a course on Claude Academy, is made up of 7 questions and closes the course. Those questions go back over the 4D Framework and its loops, the way the course applies them to research, business data and everyday workflows, and what the course says about AI use policies. A learner passes with a score of 80% or higher.